Midway through the year, a clinic director decides that relying on weekly meetings to catch problems is not enough and wants to approve outgoing work herself. She also wonders whether the next software update would undo her change. In the Claude for Law School Clinics plugin, the supervision model picked during the cold-start interview (the professor's one-time setup) is not permanent. It can be changed later by editing this file:

```
~/.claude/plugins/config/claude-for-legal/legal-clinic/CLAUDE.md
```

The clinic's configuration is stored at that path, which is version-independent, so it survives plugin updates. The director can move from the lighter-touch model to the formal review queue by editing that file, and the setting stays in place when a newer version of the plugin is installed.